An agency account director, Mei, has just connected her client's marketing measurement workspace to Claude. She stares at an empty prompt, unsure how much the connection covers or what to ask first.

The Lifesight connector for Claude provides 22 tools for marketing measurement and budget planning. They range from reporting tools such as `get_mmm_report`, where MMM stands for Marketing Mix Modeling, to planning tools such as `compare_budget_scenarios`. Mei works through natural-language questions about her Lifesight workspace.

For a starting point, the Lifesight connector's setup guide includes example questions meant to help new users get started. Mei can read those, try one against the client's workspace, and adapt the wording to the client's own channels and budget problems.